**Code review: a launch line for Claude Code in tmux**

A teammate runs the Claude Code CLI's fullscreen rendering (a research preview) in a tmux 3.6 pane. They want wheel scrolling without stray clicks, and proposed this:

```bash
CLAUDE_CODE_NO_FLICKER=1 CLAUDE_CODE_DISABLE_MOUSE=1 CLAUDE_CODE_DISABLE_MOUSE_CLICKS=1 claude
```

**Blocking: this removes wheel scrolling.** When both mouse variables are set, `CLAUDE_CODE_DISABLE_MOUSE` wins. It opts out of mouse capture entirely, which suits someone who relies on native selection all the time. Rendering stays flicker-free, memory stays flat, and `PgUp`, `PgDn`, `Ctrl+Home` and `Ctrl+End` still scroll, but the wheel, click-to-position-cursor, click-to-expand and URL clicking stop working inside Claude Code. For the stated goal, drop it:

```bash
CLAUDE_CODE_NO_FLICKER=1 CLAUDE_CODE_DISABLE_MOUSE_CLICKS=1 claude
```

Now the wheel and touchpad scroll the conversation, click, drag and hover handling is off, and left clicks do nothing inside Claude Code. The mouse is still captured, so a native click-and-drag selection requires holding the terminal's key, which is `Shift` in most terminals. Right-click and middle-click paste continue to work where the terminal supports them.

**Suggested: enable tmux mouse mode.** Scrolling Claude Code with the wheel while a different pane is active needs this in `~/.tmux.conf`, followed by a config reload:

```bash
set -g mouse on
```

**Note: some flicker may remain.** tmux releases through the 3.6 series do not implement synchronized output, which Claude Code probes for at startup and uses when the terminal reports support. If redraws flicker, move to the newest tmux or run Claude Code in a separate terminal tab outside tmux.